Reducing thinking, dealing with unrequested changes and prompting for computer use all have model-specific considerations on Claude Sonnet 5.6. So do system prompt rules, formatting instructions, effort, safeguard refusals, research and long agent tasks, and progress updates and reports. For guidance on any of these areas with this model, the place to look is Anthropic's "Prompting Claude Sonnet 5.6".